**Questions about scope on the claude-for-manufacturing intake form**

The intake form in the claude-for-manufacturing plugin (anthropics/claude-plugins-official) records a customer's RFQ, or request for quotation, at two levels: the inquiry and the line item.

*How many inquiries does an RFQ with several attachments produce?*
It produces one. A multi-attachment RFQ is a single inquiry containing several line items, with one row per part, and it is never split into several inquiries.

*What describes the inquiry as a whole?*
The header does. Six of its fields are required: `contract_version`, `site` (the plant that would build the work), `customer`, `received_at`, `source_documents` and `field_sources`. The `source_documents` list gives the name, type and page count of every file in the package. The fields `contact`, `rfq_reference` and `response_deadline` degrade, and each may be null. An RFQ that revises an earlier one uses the optional `supersedes_rfq`.

*Are there dates at both levels?*
Yes. The header can hold a `response_deadline`, while `required_delivery` is set on each line because lines can differ. The optional `eau`, estimated annual usage for a repeat part, is also a line field.

*Why does `field_sources` appear twice?*
Every field must show which file and page it came from, so that the estimator can check it without going back through the package. The inquiry-level object covers each header field and each commercial term. Every line item has a separate object limited to that line.

*Can the origin of a payment term be recorded on a line?*
No. Commercial terms are sourced through the inquiry-level `field_sources` and are never nested inside a line item's own object.